**`content` in `anthropic_beta_memory`**

`content` is a read-only String attribute of the `anthropic_beta_memory` data source in the Anthropic Terraform provider. It holds the UTF-8 text of the memory, the document stored at a path inside a memory store. The attribute is `null` whenever the response uses `view=basic`. A memory's content can be at most 100 kB, which is 102,400 bytes.

```hcl
data "anthropic_beta_memory" "example" {
  memory_store_id = "memstore_..."
  memory_id       = "mem_..."
  view            = "basic" # content is null
}
```